Duplicate scheduled tasks in Claude Desktop can result from enabling migration after users have signed in to an Enterprise Admin Console organization and rebuilt their tasks. At the next app start, each device brings over the earlier copies, which may arrive turned off or may run alongside the new ones. Admins should ask users to review their scheduled tasks. Disabling migration afterward doesn't remove what a device already brought over. For this reason, admins choose the position of the **Automatically import earlier third-party sessions** switch ahead of user sign-in.